**A Windows policy file that Claude Code ignores**

A policy saved at `C:\ProgramData\ClaudeCode\managed-settings.json` has no effect, because Claude Code doesn't read that legacy location. On Windows, the correct system directory is `C:\Program Files\ClaudeCode\`. Its counterpart is `/etc/claude-code/` on Linux and WSL, and `/Library/Application Support/ClaudeCode/` on macOS. Whichever directory applies holds `managed-settings.json`, `managed-mcp.json`, and optionally a `managed-settings.d/` directory, which together form Claude Code's file-based managed policy.